Lena maintains a Claude Code mod, an add-on with hooks that draw in a session, which lists pending translation files with an "Approve" button beside each one. Her automated check tries to press "Approve" and fails with `key each once`.

In a Claude Code mod test, `press` takes the key of a button. It reports `key each once` when the drawing holds more than one button with the key that was passed. Lena never set a key, yet her buttons collide, because buttons with the same label and no `key` prop share that label as their key. Every row's button is therefore keyed "Approve".

She gives each button its own `key` in the tree that her `ui.render` hook returns, for example `key: "approve-fr"` and `key: "approve-de"`, and passes the key of the button she wants to `press`.